**Agent versions for people who know source control**

Developers used to commit histories will find parts of Claude Managed Agents versioning familiar. The comparison is loose, but it helps to place four rules about agents, the persisted configurations that sessions reference.

| Source control habit | Counterpart in Managed Agents |
|---|---|
| Committing a change | A `POST /v1/agents/{id}` that changes the agent adds an immutable version |
| Building from the newest commit | `agent="agent_abc123"`, or an object with no `version` |
| Building from an exact commit | `{type: "agent", id, version: N}` |
| Starting a new repository | Creating a new agent |

**History.** Identifiers are plain sequential integers, with 1 for the first version. There is no equivalent of amending or rewriting: the record is append-only, and past versions cannot be edited.

**Choosing a version.** An unpinned reference is resolved when the session is created and yields the latest version at that time. Two sessions created from identical code a week apart may therefore run different configurations. A pin removes that uncertainty, as in this Python SDK call:

```python
session = client.beta.sessions.create(
    agent={"type": "agent", "id": agent.id, "version": 3},
    environment_id=environment_id,
)
```

**Backing out.** When a new system prompt makes results worse, the rollback happens at session creation. New sessions are pinned to the prior version, which still exists unchanged, while the team investigates the bad one.

**One history or two.** A better prompt or an additional tool extends the existing agent's history. A different persona or purpose starts a separate agent. The rule of thumb is to ask what the result would be called: if it would carry the same `name`, update the existing agent.